Thinking block clearing and the `block_binding` field of preserved thinking are two Claude Messages API options that conflict with turning off thinking. Each one returns a 400 error when thinking is off. Thinking is off when `thinking.type` holds the value a model accepts for answering with no reasoning first, such as `"disabled"` on Claude Haiku 5.5 or `"between_tools"` on Claude Sonnet 5.5, both at `high` effort or lower.